While reading one helper's long transcript in Claude Code, a data engineer named Ayesha types `/clear` to tidy it up, and Claude Code asks her to confirm first. The prompt appears because the command wouldn't touch the helper at all.

Ayesha is using agent teams, an experimental Claude Code feature (set `CLAUDE_CODE_EXPERIMENTAL_AGENT_TEAMS=1`) in which a lead session coordinates teammates. When she views an in-process teammate, one running inside her main terminal, input is routed two ways. Plain text and skills go to the teammate. Built-in commands go to the lead's session.

Two safeguards apply in this view. `/compact`, `/clear`, and `/rewind` act on the lead's conversation, so Claude Code asks for confirmation before running them. `/model` and `/fast` set the lead's model and fast mode, so they don't run from this view.